A chess-study app asks Claude Opus 5 for annotated opening repertoires that outgrow a single reply. Its developer wants the reply to pause and carry on later, and has two questions: does the pause mean more data is retained, and what can be read from the value that comes back?

Resumable Messages, in beta with the header `resumption-2026-10-08`, handle the pause. The API returns a resumption token, and the app later sends the complete blocks back with it. Under zero data retention (ZDR), for which the feature is eligible, pausing adds no retention, because the token stays with the client. The token is also opaque: whoever holds it can't read the output inside. A model's own data retention requirements still apply. The app has to keep the token itself, and the token expires after 24 hours.